`build-connector` is the skill that the smb-router skill of Anthropic's Small Business plugin routes to first when an owner wants a skill to use a tool not listed for it. It checks the connector directory and then connects through Zapier. After the connection exists, the tool joins that skill like any other optional connector and is subject to the same approval gates. The plugin's connector map calls its own lists "the tested paths, not a wall."